**Q: Quick check on the Claude Messages API: the browser's `new_tab` tool opens a blank tab and hands back its ID, correct?**

Correct. The `new_tab` tool opens a new empty tab and returns that tab's tab_id. Its input type is `BrowserNewTabInput`, and a call to it is a `BrowserNewTabToolUseBlock` with `name: "new_tab"` and `toolset_name: "browser"`.

Loading an address is the job of a different tool, `navigate`, whose input `BrowserNavigateInput` takes a `url` string and an optional `tab_id` naming the tab to act on. Other browser tools accept a `tab_id` too: `read_console` takes one optionally, and `close_tab` closes the tab with the given tab_id.